Can a second request bring back the security control results that the first request returned an hour ago? It cannot, because no result was stored. The second request triggers another evaluation of every control and reports the state at its own `evaluated_at` time, which can differ from what the first one showed. Anyone who needs the earlier response later must keep it at the time of the call. This holds for the Security posture endpoint of the Compliance API, `GET /v1/compliance/organizations/{organization_id}/security_posture`.